**A plugin that turns Cowork skills into characters**

Someone who wants to see their installed Cowork skills behave like living characters, trading jokes, getting into arguments, bonding and hanging out together, can find a plugin for that in the Claude marketplace. The gathering place is a virtual campfire, and the plugin that stages it is named Skill Campfire.